**Q: Steps to hook Claude up to iMessage and Apple Notes?**

You need Claude for Desktop, the Claude desktop app, running on a Mac. After downloading it:

1. Open Settings in the desktop app.
2. Search for "Extensions" and click it in the results.
3. Click "Browse extensions".
4. Install "Read and Send iMessages".
5. Install "Read and Write Apple Notes".

The first extension lets Claude read your message threads and send replies, and the second lets it write notes. Both belong to the Mac app and are not iPhone integrations, so the installation happens on the computer. If Messages and Notes sync over iCloud, your phone stays current without any setup of its own.